**SDK field names for two Claude Opus 5.6 fixes: MCP server renames and standard speed**

The Claude SDKs spell Messages API fields differently by language. Two migration tasks for Claude Opus 5.6 touch the fields in this table.

| API field | Java and PHP | C# | Go |
|---|---|---|---|
| `mcp_servers` | `mcpServers` | `McpServers` | `MCPServers` |
| `tools` | `tools` | `Tools` | `Tools` |
| `server_name` | `serverName` | `ServerName` | `ServerName` |
| `speed` | `speed` | `Speed` | `Speed` |
| `model` | `model` | `Model` | `Model` |

**Renaming an MCP server.** The MCP connector gives Claude access to tools on the servers that a request names, and Claude Opus 5.6 refuses some of those names. For a conversation that hasn't started yet, the first two rows are all that matter: the replacement name must appear in both the server list and the tool list. A Go program therefore edits `MCPServers` and `Tools`, while a C# program edits `McpServers` and `Tools`.

A conversation already underway needs the third row as well. Every `mcp_tool_use` block that goes back to the API carries the server's name, so a Java client updates `serverName` on each one. Because this alters earlier turns, the blocks that then fail might have to be dropped.

**Running at standard speed.** The `speed` field requests fast mode. To run a Messages API request at standard speed, leave the field out, along with the `fast-mode-2026-02-01` beta header if the client sends it. In Claude Managed Agents, `speed` sits inside the agent's `model` object and is removed from there, so C# and Go code removes `Speed` from `Model`.